**Our kube-proxy runs with `--masquerade-all`. Any reason that would matter to the egress gateway for self-hosted Claude Managed Agents?**

It matters a great deal. On Kubernetes, the gateway (`cma-egress`, the proxy between your sandboxes and the internet) works out which sandbox sent a request from the address of the sandbox's pod. Those pod addresses therefore have to arrive at the gateway unchanged, and `--masquerade-all` is an option that rewrites them.

The symptom to watch for is a `503` error on every request. When all requests fail that way, the probable cause is that the cluster's network is rewriting pod addresses, whether through this kube-proxy option or something similar. A `403` means something else: the host isn't on your allowed list.